**At the start of every chat**

**At the start of every chat** is an option in the **Connectors in new chats** menu under **Settings > Capabilities**, on claude.ai and in the Claude desktop app. It affects connector tools, the actions Claude can take in a linked app or service. In some chats, this option lets Claude use a tool without searching for it first. In other chats, Claude still searches for a connector's tools. Tools that are loaded leave less room in the chat for your messages and files.